**Q: Two of our teams share one Claude Managed Agents agent, and one of them wants inference in a different geography. Do we have to fork the agent?**

No fork is needed. In Claude Managed Agents (beta), the place where model inference runs, usually called data residency, is pinned with `model.inference_geo`. That field sits on the agent, the persisted config holding the model, system prompt and tools, so it acts as the default for sessions that reference the agent. An individual session can override it, which lets the second team keep the shared agent and set its own geography per session.

One caveat applies if the agent coordinates other agents: `inference_geo` is subject to a roster uniformity rule, so check that rule before combining a multi-agent roster with a pinned geography.